Aleph is a plugin listed in the Claude Marketplace on claude.com, where it carries the tagline "Ask, analyze, act on FP&A data." FP&A stands for financial planning and analysis. According to the listing, Aleph connects Claude to a user's live finance data. The page sits in the plugins area of the marketplace, at https://claude.com/marketplace/plugins/aleph, and includes an "Add to Claude" link.